Which existing features survive when a Claude API integration starts enforcing a JSON schema with structured outputs? Requests can still be streamed, submitted through the Batches API, measured with token counting, and run with extended thinking. An integration that supplies the opening of Claude's reply in advance does need a change, because structured outputs are incompatible with that technique, message prefilling.